# Worked example: one retention figure across a Google Cloud and an AWS workspace

A company uses Enterprise Frontier Safeguards (EFS), which is in beta, in two places. One workspace is on Claude Models on Google Cloud (Anthropic managed) and stores data in a Google Cloud Storage bucket. The other is on Claude Platform on AWS. An engineer wants to describe how long each keeps Sealed Safety Data, the encrypted record of prompts, responses, and model reasoning that EFS requires customers to hold in their own storage.

**Step 1: find the retention period.** The retention period is the limited time the data stays in the customer's bucket after a request is sent. For Claude Models on Google Cloud (Anthropic managed), it is up to 28 days. For Claude Platform on AWS, it is also up to 28 days after the request. The engineer writes down one number for both.

**Step 2: trace an object in the Google Cloud Storage bucket.** Call the day the object is created day 0.

- Until the object is 28 days old, it hasn't reached the age at which the lifecycle rules act.
- After it's 28 days old, the bucket's own lifecycle rules delete it.
- At least a day after that, the rules remove it permanently.

Permanent removal therefore comes no earlier than 29 days after day 0, and "at least a day" allows it to come later.

**Step 3: write the summary.** "On both platforms, Sealed Safety Data has a retention period of up to 28 days from the request. In our Google Cloud Storage bucket, lifecycle rules delete each object after 28 days of age, with permanent removal following a day or more afterward."